**Blocked MCP tools and repeat sign-ins on 3P deployments**

A connector that stayed listed but had one tool, or all of them, blocked alongside a configuration error signaled a malformed `toolPolicy` in its `managedMcpServers` entry; earlier versions dropped such entries. A fresh sign-in request from an OAuth-protected MCP connector was expected once following the update, and it recurs each time that connector's URL changes. Both came with Claude Desktop v2.37337.1, released 2026-10-13 for third-party (3P) deployments.